**I installed a plugin from my organization in Claude Desktop (Claude for Government), but its skill isn't showing up in Chat. I thought plugins worked everywhere?**

They don't apply uniformly across every mode. In Claude for Government, plugins in Claude Desktop work in Cowork and in Code. Chat is a separate case: skills that come from your organization's plugins are usable there too, but only when you run Claude Desktop 1.44121.4 or later.

So check your app version first. On anything older than 1.44121.4, use the plugin in Cowork or Code instead. On 1.44121.4 or a newer release, the skills from your organization's plugins should also be available in a Chat conversation.